To narrow down why a Windows app cannot join a Zoom meeting, a developer can ask about the meeting and then about the app. For the meeting: has the host started it, is there room left, does the number have the right 10-11 digits, and does the password match where one is required? For the app: did authentication succeed before the join, and is the user type `SDK_UT_WITHOUT_LOGIN` when JWT auth is in use? These six questions make up the join-failure checklist in the Zoom plugin's Windows Meeting SDK troubleshooting guide.